**Managed Agents + batch discount: possible?**

No. Claude Managed Agents sessions can't be run through batch processing, so the 50% discount that batching gives on Claude API tokens doesn't apply to them, even when a session runs unattended. Leave that discount out of any cost forecast for work you run as Managed Agents sessions. Batching is a lever for unattended requests you submit as a batch, such as evaluation runs, backfills and scheduled jobs, and each of those requests is single-shot with no tool loop. Current mechanics and availability are listed on Anthropic's Batch Processing documentation page, which is worth checking before you plan a workload around it.